**The order of work in the Marketing plugin's email-sequence skill**

Anthropic's knowledge-work-plugins repository contains a Marketing plugin whose `email-sequence` skill designs and drafts multi-email sequences, including full copy, timing, branching logic, exit conditions and performance benchmarks. Its intended uses include onboarding, lead nurture, re-engagement, win-back and product launch flows, complete drip campaigns with A/B test suggestions, and end-to-end maps with a flow diagram. The work proceeds in stages.

**First, inputs.** Claude is told to collect what it needs from the user. Three inputs are optional: the number of emails, timing/cadence preferences, and additional context such as offers, CTAs (calls to action) or landing pages, content assets, product features and competitor differentiators. An unspecified email count is replaced by a recommendation drawn from the skill's sequence type templates.

**Second, strategy.** The architecture is set before any drafting. It covers the narrative arc, a journey stage for each email (awareness, consideration, decision, activation, expansion), escalation logic for building intensity, urgency or value, and a success definition identifying the action after which the recipient should exit.

**Third, individual emails.** Every email gets complete, usable body copy arranged as hook, body and CTA. Paragraphs are limited to 2-3 sentences, key phrases are bolded where appropriate so that readers can scan, and tokens for first name, company name or product used personalize the text where relevant.

**Fourth, sequence logic.** Flow control is defined through branching, exit, re-entry and suppression rules. Suppression blocks a send in three cases: membership in another active sequence, an unsubscribe from marketing, or contact with support in the last 48 hours.

**Fifth, benchmarks.** Expected performance figures for the sequence type let the user set targets.